`client.beta.dreams.cancel` is the Python SDK method that stops a dream, the research-preview Claude Managed Agents job that reorganizes a memory store:

```python
client.beta.dreams.cancel(dream.id)
```

A dream that is `pending` or `running` moves to `canceled` immediately. Calling the method on a dream that is already `canceled` is an idempotent no-op. For a dream that is `completed` or `failed`, the request returns 400.